**Q: My app sends PDFs to Claude, uses citations and thinking, and counts tokens first. Am I locked to one provider?**

You aren't. PDF input, citations, adaptive thinking and effort, extended thinking and token counting are GA on the Claude API, Claude Platform on AWS, Amazon Bedrock, Vertex AI and Microsoft Foundry. So are Messages, streaming, tool use, 5-minute and 1-hour prompt caching, search results content blocks, 1M context windows, and the bash, text editor and memory tools.

Bedrock needs a model check. It serves Claude Fable 5.2, Claude Mythos 5.2, Claude Opus 5.6 and Claude Sonnet 5.6 only on its `bedrock-runtime` endpoint, whose own limits apply, so read that endpoint's page. Token counting there is unconfirmed for Fable 5.2 and Mythos 5.2.